**Q: With Claude Managed Agents, I assume ABC Legal still has to run the execution loop and manage sessions itself, and Anthropic just supplies the model. Correct?**

That isn't how the responsibility is divided in ABC Legal's deployment. Anthropic's managed infrastructure owns everything that makes an agent run: the execution loop, sessions, memory, the console and the models themselves. ABC Legal owns the prompt, the tool list, the trigger logic, the audit trail and the feedback loop on outcomes. Anthropic's August 17, 2026 customer story describes this split as mapping cleanly to how ABC Legal CTO Brandon Fuller wants to run things.